If a Claude Code cloud session reports that Claude can use fewer of an MCP server's tools than the server has, the repository's own settings are one place to look. Search `.claude/settings.json` for a deny rule that names the missing tool or the Model Context Protocol server it belongs to. Delete that rule if your session reads the file. A deny rule is only one of several possible causes of unavailable tools.